**`/code-review` in Claude Code 2.1.348**

`/code-review` changed its behavior in Claude Code 2.1.348. In the terminal and in the cloud, when running on Opus 5.5 and Fable below max effort, it now looks for missed bugs and hides minor findings. Users who want those findings displayed can pass `--include-nits` or `--include-pre-existing`, and the command then shows them.